The final decision stays with a human analyst, and coordination and analysis go to an AI agent. Under that division of labor, nobody has to pull data by hand from five systems: the agent watches transaction patterns across all of them, picks out concerning trends, drafts revised risk recommendations grounded in current regulations, and sends the drafts to the right analyst to approve. This risk assessment scenario is an illustration offered in "Building AI agents for financial services", which Anthropic published on October 30, 2025.